# Worked example: clearing crash data after Claude Desktop on third-party (3P) fails on a Windows laptop

An administrator named Priya learns that Claude Desktop on third-party (3P) crashed twice on a user's laptop. She wants to remove the leftover dumps, which can come from both the app and Windows.

She begins with the app's own files. After quitting Claude Desktop, she opens its application-data directory, the folder where the app stores its data. She deletes `sentry/queue/`, which holds unsent crash reports. Under `Crashpad/`, `Crashpad-local/`, and `Crashpad-log/`, she deletes the `.dmp` files.

Windows Error Reporting, the Windows feature that can dump an app's memory after a hang or crash, can keep copies of its own. Priya opens one place where they can remain, `%ProgramData%\Microsoft\Windows\WER\ReportQueue`, and removes each subfolder with `Claude` or `claude.exe` in its name.

To exclude the app from Windows Error Reporting from now on, she runs this in an elevated PowerShell window:

```powershell
reg add "HKLM\SOFTWARE\Microsoft\Windows\Windows Error Reporting\ExcludedApplications" /v claude.exe /t REG_DWORD /d 1 /f /reg:64
```

The window shows `The operation completed successfully.` For the rest of the fleet, she has the device management tool write the value to the 64-bit registry view.

Her ticket notes two limits of the exclusion. It names `claude.exe`, so helper programs with different file names are not covered. Her team had also set up the `LocalDumps` registry key on this laptop, so Windows will still save crash dumps to the folder specified in that key.